**Q: I asked for event-list change notifications when opening my `subscriptions/listen` stream. How can I tell whether the MCP server is actually going to send them?**

Look at the acknowledgement. Under the MCP Events extension (SEP-3415, Final, created 2026-10-05), a client requests `notifications/events/list_changed` by setting `eventsListChanged` to true in the `notifications` filter of `subscriptions/listen`. The server replies with `notifications/subscriptions/acknowledged`, and it echoes `eventsListChanged` there if it agrees to honor the request.

When the field is missing from the acknowledged filter, the server has not agreed. A server that did not declare `listChanged: true` in its settings for `io.modelcontextprotocol/events` always leaves it out. That setting defaults to `false`, so a server with an empty settings object supports events but sends no list-change notifications.